`medium` is the default effort level of Claude Opus 5.5 and the recommended place to begin among the five levels it supports. Effort controls how many tokens the model spends. Claude Opus 5 and earlier Opus models default to `high`, so a request without `effort` runs one level lower on Claude Opus 5.5. Test several levels on real tasks instead of reusing an older model's setting. At `xhigh` or `max`, set a large `max_tokens`, the hard limit on thinking plus response text. A Messages API request sets the level like this:

```json
"model": "claude-opus-5-5",
"output_config": {"effort": "medium"}
```